**Does Verity by Codacy keep anything from one session to the next? I assumed its findings carry forward somehow.**

Your assumption is correct, going by the plugin's listing in the Claude marketplace. Verity by Codacy is described there as a pair programmer for coding agents that catches logic errors, intent gaps and security flaws before code reaches Git. The listing states that what Verity catches feeds a knowledge base, and that the next session builds on it. A problem caught today is therefore meant to add to what a later session starts from, beyond the fix that Verity hands back at the time.